Runtime annotations, in the vocabulary of the Model Context Protocol (MCP) Tool Annotations Interest Group, are tool annotations that change between invocations of a tool. The group's charter lists as an open question whether they should be added to the protocol, and it gives no answer. The Interest Group explores the topic as part of its look at the future of the annotation model. It produces recommendations only, so any actual specification change would be made through the SEP process.